**Checking the size of an environment's host allowlist**

For an environment hosted by Anthropic, the Claude Compliance API activity feed (`GET /v1/compliance/activities`) reports how many hosts are on the allowlist. A parser should handle a missing value, since the count is left unset whenever the networking mode has no allowlist. The number sits in the `anthropic_cloud` config summary, beside `networking_type`, under the field name `num_allowed_hosts`.